OAuth 2.0 authentication and Streamable HTTP transport are the two connection standards named in a Claude marketplace listing for an app-building plugin. The first concerns how access is authenticated, and the second concerns how messages travel to and from the server. The server that supports both is Replit's MCP (Model Context Protocol) server. According to the same marketplace entry, it is integrated with the cloud development platform that Replit runs.